**Adding keyword search to a code-search tool**

Priya maintains an internal tool that answers questions about her company's repositories with Claude. Her embedding search finds related ideas but misses exact function names. The Claude Cookbook guide "Enhancing RAG with contextual retrieval" (published September 13, 2024) addresses this gap with Contextual BM25. BM25 is a probabilistic keyword ranking algorithm, and the contextual version searches each chunk together with a generated description of it.

The guide wraps this in a Python class, `ElasticsearchBM25`, which needs Elasticsearch running locally. Constructing the object connects to port 9200 and creates the index, named `"contextual_bm25_index"` unless Priya passes another name.

```python
from elasticsearch import Elasticsearch
from elasticsearch.helpers import bulk

class ElasticsearchBM25:
    def __init__(self, index_name: str = "contextual_bm25_index"):
        self.es_client = Elasticsearch("http://localhost:9200")
        self.index_name = index_name
        self.create_index()
```

The `bulk` helper is imported for loading chunks into the index later.